**Claude Tag Bundle**

A Claude Tag Bundle is a named set of access, such as connectors and repositories. Bundles can be attached to Slack channels and workspaces. The Claude Tag API, which is in beta and open only to Claude Enterprise organizations, shows where each Bundle is attached, so an admin can follow a given Bundle to the channels and workspaces that it targets.